Serena, an MCP server for semantic code analysis offered as a Claude plugin, counts "token-efficient codebase interaction" among its key features, alongside symbol-level code extraction and precision editing. The description comes from its listing in the Claude plugin marketplace. The same listing says that Serena's toolkit exploits the relational structure of code in order to help Claude work effectively on complex projects.